**Q: I'm connected to my remote MCP server in the MCP Inspector web UI. Where can I see its Server Card?**

Open **Connection Info**, the panel of collapsible sections for your connection, and look for **Server Card**. The web client has offered this since Inspector 2.21.0, for Streamable HTTP and SSE connections. A Server Card is a static JSON document that describes a remote MCP server well enough to connect to it. The section has two buttons at its top, **Run hosting checks** and **Refresh**.

The Inspector first looks for the card at the source it saved when you imported the server from a card. Failing that, it uses the reserved location `<server URL>/server-card`.